**Where in the Console can I see a Managed Agents session's spend against its budget? I'd also like the raw event JSON, since the transcript is a bit too tidy for debugging.**

Both are in the Inspector, the side panel of the Claude Managed Agents session viewer (Developers and Admins only), which you toggle with `d`.

The **Session** tab holds the session's details and metadata, along with a chart of cumulative cost plotted against the budget. The **Events** tab lists raw events in server order and gives you the JSON for each one. That tab also has a **Deltas** view, which covers messages that streamed while you had the page open, so keep the page open during a run if you want them there.